`path_prefixes` is the one optional field in a request that adds a Bundle credential through the Claude Tag API (beta, Claude Enterprise organizations only). It is a list of strings naming the paths that get the credential, and it defaults to every path. The other three fields are required: `display_name`, a string; `allowed_hosts`, a list of strings naming the hosts that get the credential; and `auth`, an object with the secret and settings for one credential type. A refusal of any field means the API stores nothing.